**Reading a zero cost for a customer-paid request**

A cost of 0 on a linked customer's request is expected when the customer paid for it: the platform owed nothing, so its cost before credits is zero. That value appears in the `amount` field. A platform that wants a figure independent of the payer should read the list-price cost, which is in `list_amount`. The two fields come from the cost endpoint of the Usage and Cost Analytics API, a beta API that platforms use to monitor Anthropic's linked billing (also beta), under which Anthropic bills linked Claude Console organizations directly.